Guidance counselors feed a scholarship finder lists of foundation links, some of them long dead. In one session only three pages loaded, and then retrieval stopped with an error, although the developer had allowed five:

```json
{"type": "web_fetch_20250910", "name": "web_fetch", "max_uses": 5}
```

The web fetch tool in the Claude Messages API counts failed fetches against `max_uses` exactly as it counts successful ones. Two dead links plus three good pages used up all five. When Claude calls web fetch directly once more than the limit allows, the `web_fetch_tool_result` block comes back as an error whose code is `max_uses_exceeded`. The developer can treat that code as a spent allowance and pick a limit with room for broken links. The code applies to direct calls; going over the limit from code execution ends the code execution run with an error instead.